**Step 9a, Floor view, in the `daily-production-report` skill**

Step 9a is the floor view step of `daily-production-report`, a skill in the Claude for Manufacturing plugin (a reference implementation in anthropics/claude-plugins-official). Its rules live in `reference/floor-schematic.md`, which is to be read first. A setup turn runs when the user attaches a floor plan, or asks for a floor view while none is on file. It states the count first, proposes each match with both spellings verbatim, lists what went unmatched on either side, and asks for a yes per area. Turn 1 shows; turn 2 saves, and only with a name or role the person typed.